Priya is a freelance developer who keeps a kitchen timer beside her keyboard and guesses afterwards how much each Claude Code session cost. She would rather see both numbers while she works.

Claude Code's status line covers this. It is a customizable bar at the bottom of Claude Code that runs a shell script she configures, sends that script JSON session data on stdin, and displays whatever the script prints. Two fields carry what she wants: `cost.total_cost_usd` holds the session's estimated cost, and `cost.total_duration_ms` holds its elapsed time.

A Bash script can pull both with `jq`:

```bash
#!/bin/bash
input=$(cat)
COST=$(echo "$input" | jq -r '.cost.total_cost_usd // 0')
DURATION_MS=$(echo "$input" | jq -r '.cost.total_duration_ms // 0')
printf '$%.2f | %sm\n' "$COST" "$((DURATION_MS / 60000))"
```

She saves it as `~/.claude/statusline.sh`, runs `chmod +x ~/.claude/statusline.sh`, and sets `statusLine` in `~/.claude/settings.json` with `type` `"command"` and `command` pointing to that path.